**`CLAUDE_CODE_MCP_STARTUP_WAIT_MS`**

`CLAUDE_CODE_MCP_STARTUP_WAIT_MS` sets the length of the first-turn wait in a Claude Code self-hosted session, which is a cloud session executed by a runner on your infrastructure (public beta on Team and Enterprise plans). Once the message arrives, the first turn holds for up to 2 seconds for stdio MCP servers that haven't finished connecting, and the first reply is slower while it holds. Set the variable in the runner's environment. It alters only the duration and leaves the set of covered servers unchanged. Claude Code v2.1.274 or later is required.